**What Pinegap is for**

Pinegap, according to its Claude marketplace listing, helps power the day-to-day fundamental research workflows of buy-side equity analysts and portfolio managers. The listing names three kinds of firms where those users work: hedge funds, mutual funds and RIAs (registered investment advisers). It describes the work covered as running "from idea generation and ramping up on new companies to ongoing maintenance research."